**Q: Six services share one Claude Platform workspace, each with its own API key. Is code review my only way to make them all run inference in the same place?**

No. Set the policy on the workspace in the Claude Console, and it covers every key in that workspace. Two settings are involved:

- `allowed_inference_geos` restricts which geos can be used. A request naming any other geo gets a 400 error.
- `default_inference_geo` is the fallback when a request omits `inference_geo`, and it must be an allowed geo.

These workspace controls and the per-request `inference_geo` parameter together replace the legacy organization-level US-only opt-out. On Claude Models on Google Cloud (Anthropic managed), both settings are read-only, so US-only inference there means setting `inference_geo: "us"` on each request.